A graduate student is writing a Zoom app for her lab's weekly seminars. It should react to meeting events while the attendance screen is open and stop reacting once she closes that screen.

In the Zoom Apps SDK (`@zoom/appssdk`), this is the job of an event listener, a handler function attached to a named event. The API reference in the Zoom plugin's zoom-apps-sdk skill (GitHub repository anthropics/knowledge-work-plugins) shows one call to register a listener and one to remove it, using `onMeeting` as the event name:

```javascript
zoomSdk.addEventListener('onMeeting', (event) => { ... });
zoomSdk.removeEventListener('onMeeting', handler);
```

Both calls take two arguments: the event name and a handler function. She calls `addEventListener` when the screen opens and `removeEventListener` when it closes. Since removal asks for the handler too, she stores her function in a variable such as `handler` and passes it both times. The skill's `events.md` file holds the complete event reference.